Project Glasswing is the program under which Anthropic announced Claude Mythos Preview on April 7, 2026. Claude Mythos Preview was made available as a gated research preview, and its intended use was defensive cybersecurity work. The gate was an invitation: at the time of the announcement, only those who had been invited could get access.